Migrating a personal Claude account into a Team or Enterprise organization leaves your custom skills behind, because they aren't among the things that move. Save a copy of each one worth keeping before you migrate. For any skill you created or uploaded, open its details from the skills list, then use the "..." button beside the toggle, where the menu item you need is "Download."